The `mcp_server_url` argument of `anthropic_beta_vault_credential`, a resource in the Anthropic Terraform provider (beta), determines which MCP server the credential is used for. The API matches a vault credential to an agent's MCP server by URL alone. For that reason, `mcp_server_url` has to hold the same URL that appears in the agent's `mcp_servers` entry for that server.